`cma-primitives.md`, the features inventory in Anthropic's launch-your-agent repository on GitHub, lists four best practices for custom tools in Claude Managed Agents, meaning the tools that the client executes itself. The first is to write very detailed descriptions. The second is to consolidate related operations under one tool that takes an `action` parameter. The third is to namespace tool names, and the fourth is to return only high-signal output.